**The usage credits options menu and `.docx` uploads in Claude Code 2.1.323**

The options menu added in Claude Code 2.1.323 appears when a model needs usage credits that are turned off or used up. It offers three choices: stop, switch to usage credits, or upgrade. The same version also extended the Artifact tool, whose asset uploads now support `.docx` files.